**Q: Our logging helper records the status code, request ID, retry count and elapsed time from every raw response. What breaks in it when the `anthropic` Python SDK goes from 0.x to 1.x?**

Those reads keep working as written. On a `.with_raw_response` result, `.headers`, `.status_code`, `.url`, `.request_id`, `.retries_taken`, `.http_response` and `.elapsed` are unchanged from 0.x. They are plain attributes, so you never await them, even on the `AsyncAPIResponse` that async clients return in 1.x.

```python
raw = await client.messages.with_raw_response.create(...)
print(raw.status_code, raw.request_id, raw.retries_taken, raw.elapsed)
```

If the helper also logs the body, that part does change: `raw.text` becomes `raw.text()`, or `await raw.text()` on an async client.